**Q: I thought Managed Agents credentials were a top-level thing on the beta client in Rust. Why can't I find them there?**

Credentials live under a vault. In the Anthropic Rust SDK, you reach them through the beta accessor `client.beta().vaults().credentials()`, and every path includes the vault ID:

- `create(CredentialCreateParams)` and `list(CredentialListParams)` call POST and GET on `/v1/vaults/{vault_id}/credentials`.
- `retrieve`, `update` and `delete` call GET, POST and DELETE on `/v1/vaults/{vault_id}/credentials/{credential_id}`.
- `archive` calls `POST /v1/vaults/{vault_id}/credentials/{credential_id}/archive`.

Awaiting `create`, `retrieve`, `update` or `archive` returns `BetaManagedAgentsCredential`. The `list` method returns `Page<BetaManagedAgentsCredential>`, and `delete` returns `BetaManagedAgentsDeletedCredential`.